A script that sweeps through a Claude Managed Agents (beta) session and archives every child thread will be refused on some of them if a dynamic workflow run is open. Those threads are the server's to archive, and it archives all of them by the time the run ends, so the script can leave them alone. Unless the server already archived the thread, the attempt returns status 400, and `error.details.error_code` holds `"workflow_run_open"`.